**We've finished planning, and now I need the actual assets: a landing page, a newsletter, a few social posts. Do I run /campaign-plan again for those?**

No, `/campaign-plan` in Claude's Marketing plugin generates the campaign brief. For the assets themselves, the same plugin has `/draft-content`. That command drafts blog posts, social media content, email newsletters, landing pages, press releases, and case studies. Its drafts come with channel-specific formatting and SEO (search engine optimization) recommendations. All three items on your list fall within what `/draft-content` handles. The Marketing plugin may not be available to you yet if your admin manages plugins.